Shorter answers reduce Claude API cost in two places. First, an output token costs five times as much as an input token on Claude Haiku 5.5, Claude Sonnet 5.5, Claude Opus 5.5, Claude Fable 5.2, and Claude Fable 5.1. Second, in an agent loop each token the model writes comes back as input on every later turn, so a long answer is paid for again and again.